Contracts, payroll, compliance, legal entities, org structure, and time off are the six areas grouped under "global employment" in one Claude marketplace listing on claude.com. The operator of that global employment, by the listing's own account, is Remote. The same entry offers Remote MCP, a connector that links AI tools to the employment infrastructure that Remote runs.